During a management call, a venture investor hears that the target's top three customers make up about 40% of revenue. She has the company's financials but no idea whether that share is typical or alarming for the sector.

Web Search in Claude fits this gap. When building a financial model with Claude, enabling Web Search is optional, but it lets Claude incorporate current market context and historical scenario precedents alongside the figures from connected data providers.

She makes sure Web Search is enabled, then adds explicit requests to her modeling prompt. The example in Claude Academy's "Build financial models" use case asks Claude to search the web for healthcare SaaS customer concentration benchmarks. It also asks for recent healthcare SaaS growth trends to stress-test a 35% growth assumption.